Code changes from Claude can compile while taking the wrong approach, and a smoothly written report can rest on an incorrect citation. Errors like these survive a diff review, a test run or a quick skim, because such checks expose only visible problems. Faulty assumptions, absent context and claims that sound plausible but are false can pass through. The checks still count as genuine verification. Anthropic's AI fluency research names this look-and-see practice observational verification.